Recruiters paste rough job descriptions into a hiring tool that has Claude Haiku 4.5 rewrite them as polished postings. The prompt runs together the rewriting rules, a paragraph about the company and the pasted draft. When a draft contains a line like "keep it casual on Fridays", the rewrite occasionally treats it as a style rule.

XML tags mark those boundaries. When a prompt mixes instructions, context, examples and variable inputs, wrapping each kind of content in its own tag helps Claude parse it unambiguously and reduces misinterpretation. The technique applies to current models: Claude 4.6 and later, and Claude Haiku 4.5.

```xml
<instructions>
Rewrite the draft as a job posting under 300 words.
</instructions>

<context>
The company builds scheduling software for restaurants.
</context>

<input>
{{RECRUITER_DRAFT}}
</input>
```

The names `<instructions>`, `<context>` and `<input>` are example choices, and each one encloses a single type of content.